The SAST Evaluation Tool in anthropics/claude-code-security-review, which evaluates the repository's Static Application Security Testing tool on GitHub pull requests, has three software requirements:

- Python 3.9+
- Git 2.20+, needed for worktree support
- The GitHub CLI (`gh`), used for API access

The Git minimum follows from the tool's design, since it creates a git worktree for each pull request that it evaluates.